**Q: I ran `npm install -g @quickdesign/cli` and figured the setup and login would happen by themselves during install. Isn't that how it works?**

It isn't, and that is by design. The bootstrap command `quickdesign init` does not run automatically after `npm install`. The QuickDesign CLI's README gives two reasons: running it automatically would break CI or scripted installs, and it would silently change `~/.claude/skills/` without your consent.

You run it yourself, once and on purpose, the first time you use the CLI on a machine. Afterwards, `quickdesign whoami` verifies that you are logged in:

```bash
quickdesign init
quickdesign whoami
```

Each new machine needs its own first run of `init`.